Claude Code GitLab CI/CD (beta) gives implementation help inside a merge request (MR) discussion. The developer mentions `@claude` and describes the problem, for example:

```text
@claude suggest a concrete approach to cache the results of this API call
```

Claude then proposes changes, adds code with appropriate caching, and updates the MR. Triggering a job from a comment relies on the optional mention-driven setup, in which an event listener calls GitLab's pipeline trigger API when a comment contains `@claude`.